An inventory-lookup tool inside a Claude-powered warehouse assistant returns supplier discount codes along with stock counts. The developer figures this is harmless: a distributor that holds its own storage bucket has never had a request flagged, so surely it has nothing readable to learn from.

That reasoning is unsafe under Enterprise Frontier Safeguards (EFS) on Claude Platform. A customer who holds the bucket and also sends requests might infer text that the vendor adds to those requests, even when no Safety Case (a case the customer's team reviews) exists. The exposed text includes the system prompt, tool definitions, and tool results. Secrets belong outside all of it, so the developer should strip the discount codes from the tool's results and check the system prompt and tool definitions for similar material. A vendor that must keep its prompts from a customer should hold the bucket itself.